A language-tutoring company is adding ten more machines to run its agent's shell commands. The engineer's provisioning checklist has an open question: does each new machine, and the mobile backend too, need the secret that unlocks the model?

With self-hosted Claude Managed Agents, neither does. That secret is the inference credential. The server holds it, and it authenticates the server's model calls to your inference provider. The server (`cma-server`) runs the agent loop and calls the provider whenever the agent needs the model, so applications and workers don't need this credential.

The checklist gets two other entries. Workers that poll the server on the new machines hold an environment key, which covers one environment's work queue and its sessions. The mobile backend holds the server API key, which authenticates its requests to your server.